The clinical-trial-protocol skill in Anthropic's anthropics/healthcare repository sorts a primary endpoint into one of three types. A continuous endpoint is a mean change or score change, such as "Mean change from baseline in systolic blood pressure". A binary endpoint is a proportion, success rate or response rate. A time-to-event endpoint measures survival or time to progression; the skill notes that this type is not commonly used as a primary endpoint in Phase 2/3 but is possible.